# Troubleshooting: JSON decode errors and missing connector calls in Claude Science transcripts

**Setting.** A Python script reads Claude Science desktop sessions through the Compliance API local session messages endpoint (Claude Enterprise organizations only; coverage of some products is in beta) to list which connectors, meaning MCP servers, were called.

**Symptom 1: `json.loads(block["input"])` raises an error.** The `input` of a `tool_use` block is a JSON-encoded string. When `tool_use_input_max_bytes` cuts it, the string ends on a character boundary, gains an appended truncation notice, and stops being valid JSON. The block then has `"truncated": true`, so check that flag before decoding.

**Symptom 2: no tool name mentions a connector.** The `mcp__<server>__<tool>` naming applies to Cowork and Claude Code. Claude Science invokes connectors from code run by its `repl` tool, so look inside the decoded input for calls such as `host.mcp("<server>", "<tool>", ...)`.

**Symptom 3: long scripts show no connector call.** The 10,000-byte default can end the input before the call appears. Request these sessions with `tool_use_input_max_bytes=-1`.

```python
import json

def repl_inputs_with_connectors(messages):
    for message in messages:
        for block in message["content"]:
            if block["type"] != "tool_use" or block["name"] != "repl":
                continue
            if block["truncated"]:
                print("cut input, raise the cap if possible:", block["id"])
                continue
            parsed = json.loads(block["input"])
            if "host.mcp(" in str(parsed):
                yield block["id"], parsed
```

**Symptom 4: the call is there, but its output is not.** Connector output reaches the matching `tool_result` only where the code printed it.

**Not fixable by these parameters.** A long `text` block stops at about 1 MiB and is flagged `"truncated": true`. No parameter raises that cap.